Warp Agent, the coding agent built by Warp, had logged 40 million conversations in total according to Anthropic's case study of the company. Of the tokens in those conversations, 65% were routed to Claude models. The study also stated that Warp processed 55 billion Claude tokens per day on its platform.